# Look-alike names in the Anthropic Java SDK

Several names in Anthropic's Java library for the Claude API are easy to mix up. This glossary sets them side by side.

**`HttpResponse` and `HttpResponseFor<Message>`.** Both are in `com.anthropic.core.http`. The first is the binary response of a file download. The second is the raw response to a Messages call, obtained with `client.messages().withRawResponse().create(params)`. Calling `requestId()` on it returns an `Optional<String>` holding the `request-id` header, the identifier to quote in a report to Anthropic.

**`@JsonProperty` and `@JsonPropertyDescription`.** Only the first affects membership in the JSON schema generated for a tool class's parameters: it brings in a field or getter method that isn't `public`. The second adds descriptive text. The true counterpart of `@JsonProperty` is `@JsonIgnore`, which takes a `public` field or getter method out.

**`client.files()` and `Files`.** The former is the SDK's namespace for uploads and downloads, and the latter is `java.nio.file.Files` from the JDK. They meet when a download is sent to an `OutputStream` with `transferTo`, which accepts any such stream:

```java
try (HttpResponse response = client.files().download(params)) {
    response.body().transferTo(Files.newOutputStream(Paths.get(path)));
} catch (Exception e) {
    throw new RuntimeException(e);
}
```

**`client.messages()` and `client.messages().batches()`.** A single message is created directly on `client.messages()`. Batch processing with message batches is reached one call deeper, under `batches()`.